Recording & Transcription is a use-case guide in the Zoom plugin, a partner-built Claude plugin kept in Anthropic's `knowledge-work-plugins` GitHub repository. The guide covers downloading cloud recordings from Zoom meetings and accessing their automated transcripts. It reaches both through Zoom webhooks and the Zoom REST API, and it names archival, compliance and further processing as the reasons for doing so. The file sits at `partner-built/zoom-plugin/skills/general/use-cases/recording-transcription.md`.